claude.ai is the place to visit for chatting with Claude. For questions, Anthropic offers two other addresses: support.claude.com reaches the support team, and anthropic.com/discord leads to the Discord community. A user who wants to experience Claude firsthand can begin a conversation at https://claude.ai and turn to either of those contacts if a question comes up.